**I built several Specialists in the Claude Science desktop app. Do I lose them all in the move to Claude?**

They come over, with one exception. If you use claude.ai/move-claude-science to add your work from the old Claude Science desktop app to Claude, the Specialists you made arrive as plugins. Look for them in that form after the move.

The exception applies when your organization has HIPAA compliance enabled: in that case, Specialists don't come over this way. You can recreate one yourself by making a new plugin with the same skills and instructions. Also, on Team and Enterprise plans, an admin may need to allow the move before you can add your app work.